Build with WordPress works with WordPress Studio, according to the plugin's listing in the Claude plugin marketplace on claude.com. The listing names two purposes for the pairing: previews and deployment. The plugin itself is for building WordPress themes, plugins, custom blocks and online stores with Claude, and WordPress Studio is the tool it works with for previewing and deploying.